Lena, a marketing manager, needs her plugin to reach three things: a program on her own computer, a hosted service that she signs in to with OAuth, and a REST API. She asks whether they all connect the same way.

They don't. External services are integrated through MCP servers, and the create-cowork-plugin skill in Anthropic's knowledge-work-plugins repository pairs each server type with a use: stdio for local servers, SSE for hosted servers with OAuth, and HTTP for REST APIs. During Phase 3, Design & Clarifying Questions, Claude asks which server type applies. It also asks what authentication method to use and which tools should be exposed, so that each server is fully specified before any files are created.